The MCP tunnels management API, part of a research preview, received a new surface on June 22, 2026. It moved to `/v1/tunnels` on the Claude API and used the `workspace:manage_tunnels` WIF scope together with this beta header:

```
anthropic-beta: mcp-tunnels-2026-06-22
```

The previous location, `/v1/organizations/tunnels` on the Admin API, stayed available during a migration window.